An event planner knows she made a vendor comparison in Claude Cowork back in June 2026, but she can't remember where it lives. She has been scrolling through old conversations and searching her email for a link.

The **Artifacts** view is the quicker route. Her comparison is a live artifact, the term for an artifact made in Cowork before August 19, 2026, and live artifacts stay in that view. She selects "Artifacts" from the sidebar and looks for the "Cowork" label, which marks live artifacts. If the list is long, the "Filter by" dropdown at the top right narrows it. These steps may look different if she has the new Claude experience that combines chat and Cowork, which she can recognize by a message box without "Chat" and "Cowork" options.